# Troubleshooting: Claude Tag responds differently after a disconnect or bundle change

These entries cover Claude Tag, Claude working in Slack.

**We disconnected the workspace, but Claude still answers direct messages.**
This is expected. After an Owner disconnects a workspace, only channel responses end immediately. One-to-one direct messages continue on each member's own Claude account until the deletion removes that member's account link, the tie between their Slack and Claude accounts.

**We disconnected our Enterprise Grid, but one workspace still works.**
Check whether that workspace was paired individually. A Grid disconnect affects only workspaces without their own pairing. Claude stops responding in those, and they lose the same data as in a workspace disconnect, plus the app's installation credentials. An individually paired workspace stays connected and keeps its data until an Owner disconnects it. Until every one of them is disconnected, other grid data can remain as well, such as account links and the sessions, memory, and routines in channels shared across the grid's workspaces.

**Claude works in channels, but one member's direct messages and personal connectors don't.**
The member may have selected **Disconnect** in the Claude app's **Home** tab in Slack. That removes their account link and revokes the tokens Claude Tag held for them. Reconnecting restores one-to-one direct messages and personal connectors. Their earlier conversations, notes, and the channel work they started were not deleted, because those go with the workspace.

**Claude replies but has lost access it used to have.**
Look at the bundle, the organization-level item that applied that access. An Owner or Claude Tag admin may have removed the place from its **Where it applies** list, which removes the binding. They may instead have deleted the bundle, which deletes its credentials everywhere it applied. Memory, routines, and transcripts are unaffected in both cases.